Signing a vendor AI agreement, certifying an impact assessment and approving an AI use case for deployment all carry legal consequences. A non-lawyer who reaches one of these steps is promised a pause, a question about whether an attorney has reviewed it with them, and a short brief meant to speed up the attorney conversation. The promise is part of what the `cold-start-interview` skill says at setup to users who are not lawyers. The skill belongs to ai-governance-legal, Anthropic's AI governance plugin in the claude-for-legal GitHub repository.